**What "tool_use ids were found without tool_result blocks immediately after" points to**

The message "tool_use ids were found without tool_result blocks immediately after" is a cue to review how tool results are formatted in a Claude API request. One rule to verify is position in the history: the `user` message with `tool_result` blocks must directly follow the `assistant` message whose `tool_use` blocks it answers, with no other message in between. With async tools, that requirement covers only the first `tool_result` block for each call.